Elena's report generator occasionally stops early, and the paragraph Claude was in the middle of writing is missing from the returned content. She wants to show editors the unfinished piece so they can see where generation ended.

A beta Messages API response (`POST /v1/messages`) has an optional `incomplete_content` array for this. It holds the block that was left out of `content` because the response stopped before the block finished. The array is `[]` when no block was left out or when the block is not shown, so an empty array does not prove that everything completed.

When streaming, it is also `[]` in the `message_start` event. A streaming client builds the list itself from the block that closes with `incomplete: true`.

Elena can display or log these items, but she must not send one back in a request, so her code keeps them out of `messages`.